Expect a cost statement and an approval request before Claude Code replays any of your captured sessions to measure dropped `thinking` blocks. The charge exists because every replay is a real Messages API request at the model's normal rates. Output is limited to a few tokens per replay, and your tools stay idle because `tool_choice` is `none`. These rules apply to `/claude-api preserved-thinking-migration`, a subcommand of the `claude-api` skill.